Which steps deserve their own helper? Nadia is refining an AI assistant for a wholesale food distributor and has two candidates: a stock query that returns long listings of which one line matters, and a brief note the assistant uses in full. Anthropic's article "Building multi-agent systems: When and how to use them" says context isolation, giving a subtask to a subagent with its own context, is most effective in three cases. The subtask generates high context volume (more than 1000 tokens) and most of it is irrelevant to the main task. The subtask is well-defined, with clear criteria for what information to extract. Or it is a lookup or retrieval operation that requires filtering before use. Nadia's stock query fits if the listings exceed 1000 tokens, while the brief note does not.